Maya is a designer with no admin rights. She hears that her company has a ready-made set of instructions for Claude that would help in her team's Slack channel, and she expects to wait on an IT ticket.

In Claude Tag, a channel member can request it directly. Maya asks Claude to add the plugin, a packaged set of skills, either in the channel or from the channel's Configure page. The plugin has to be available to her organization. Claude proposes the change and adds the plugin only after someone in that channel selects **Confirm**.

This route is closed when **Channel member edits** is set to **Block**, and then an admin has to add the plugin. After it is added, Maya starts a fresh thread, because plugin changes apply to new threads only.